Claude Platform on AWS, Claude in Amazon Bedrock, and Amazon Bedrock through `bedrock-runtime` are three routes that give AWS customers access to Claude. Anthropic documents each one separately, and each has its own client in the Claude SDKs:

- Claude Platform on AWS uses `AnthropicAWS`.
- Claude in Amazon Bedrock uses `AnthropicBedrockMantle`.
- Amazon Bedrock through `bedrock-runtime` uses `AnthropicBedrock`.

The two Bedrock client names look alike, but they belong to different routes.